# Memory Stores for Managed Agents on Amazon Bedrock

A memory store is a named container for agent memories. In the Claude API beta on Amazon Bedrock, it is a Managed Agents object whose `type` is `"memory_store"`. Creating a store and using it are separate steps: you create the store, and you then attach it to a session by listing it in that session's `resources[]`. The value that identifies the store for attachment is its `id`.

## Where the request goes

Stores are created with a `POST` to the path `/anthropic/v1/memory_stores`. The host is regional, `https://bedrock.$AWS_REGION.amazonaws.com`, where `$AWS_REGION` stands for your AWS Region. Put together, the URL is:

```
POST https://bedrock.$AWS_REGION.amazonaws.com/anthropic/v1/memory_stores
```

## Where the memories are kept

The optional `backend` body parameter decides where a store's memories live. One backend type is listed, and it is written like this:

```json
{"type": "managed"}
```

Under the managed backend, the service looks after the memories itself. You do not provide an S3 bucket, and nothing is mounted in the sandbox.

Three ways of writing the request lead to the same result. You can leave `backend` out, you can send `"backend": null`, or you can send `{"type": "managed"}` explicitly, and in each case the store uses the managed backend.

The backend is fixed at creation. Once the store exists, its backend can't be changed, and the `backend` value in the returned store object stays the same for the life of the store.